"Just switch on storage, that's what the 404 means," a teammate tells the maintainer of a chess-annotation service after calls to Claude Mythos 5.1 fail on the Claude API. Their organization has a legacy zero data retention (Legacy ZDR) arrangement.

The teammate may be right, but the status alone doesn't prove it. Claude Mythos 5, 5.1 and 5.2 are Covered Models, which require 30-day data retention unless the organization qualifies to use them with zero data retention. They report an unmet requirement as a 404 `not_found_error`. The same 404 can also mean that the organization doesn't have access to the model.

The maintainer's first step is asking the account team to confirm access, and retention comes only after that. The order matters, since enabling 30-day retention for a workspace covers its requests to every model, not only Claude Mythos 5.1.